Gloria leads a small legal aid office, and her description of the client intake process lists only hours spent per week. She has left out that the whole thing stalls whenever one colleague is on holiday.

For workflow improvement planning with Claude in Claude.ai, speed is only one dimension. Four other kinds of observation lead to better solutions:

- Where quality suffers, as in "errors creep in during manual data entry."
- Where knowledge is trapped, as in "only Sarah knows how to do this."
- Where scaling fails, as in "works for 50 clients but breaks at 100."
- Where stress peaks, as in "always a rush right before board meetings."

Gloria's holiday problem is a case of trapped knowledge. She adds it to her planning template, checks the other three categories against her intake process, and then gives the document to Claude.